A math professor has her integration notes and a topic outline ready, but she is staring at an empty Claude chat box, unsure what to ask for.

The opening message should describe the kind of course materials she wants Claude to create, based on her handwritten notes and her course objectives. A prompt for her case reads:

```
I'm a math professor converting my handwritten integration notes into professional course materials. I have:

• Handwritten notes with equations
• A typed outline of topics

Craft a professional-looking LaTeX document, resembling a published textbook page with colored boxes and precise equations, then convert it to PDF.
```

This request tells Claude who she is, what she has, how the result should look, and the formats she wants: a LaTeX document (LaTeX being a typesetting system for math) and then a PDF.